**`to_param()`, credential errors and tool objects in the Anthropic Python SDK**

`Message.to_param()` and `BetaMessage.to_param()` were added to the Anthropic Python SDK in version 1.5.0 (2026-09-10), as were the credentials errors `CredentialsError` and `IdentityTokenFileError`. In that version, `messages.create`, `parse`, `stream` and `count_tokens` began accepting tool objects directly. Support for async credential token providers followed in version 1.6.0 (2026-09-15).

```python
param = message.to_param()  # message is a Message or a BetaMessage
```